**Can someone paste a sample success response for getting file metadata from the Claude API? I need it as a mock in my tests.**

Here is the example 200 response for the Claude API's Get File Metadata endpoint, `GET /v1/files/{file_id}`:

```json
{
  "id": "file_011CNha8iCJcU1wXNR6q4V8w",
  "created_at": "2025-04-15T18:37:24.100435Z",
  "filename": "document.pdf",
  "mime_type": "application/pdf",
  "size_bytes": 102400,
  "type": "file",
  "downloadable": false,
  "expires_at": "2025-05-15T18:37:24.100435Z"
}
```

It is a `FileMetadata` object describing a PDF called `document.pdf` of 102400 bytes. The file was created on April 15, 2025, and its `expires_at` value falls on May 15, 2025. The `type` is the string `"file"`, and `downloadable` is `false` in this sample. When you copy it into a mock, keep `size_bytes` as a bare number and `downloadable` as a bare boolean, without quotes.